A developer at a local news site finds that a job in her team's cloud environment cannot fetch data from a partner's domain. She suspects the domain was never put on the list of places the container may reach, and she wants to check. The Anthropic Terraform provider's `anthropic_beta_environments` data source shows that list in `allowed_hosts`, a read-only List of String that specifies the domains the container can reach.

The attribute belongs to the `limited` network policy, so its full path is `items.config.cloud.networking.limited.allowed_hosts`. Assuming the first environment returned is a cloud one with a `limited` policy, she reads it like this:

```hcl
data "anthropic_beta_environments" "all" {}

output "reachable_domains" {
  value = data.anthropic_beta_environments.all.items[0].config.cloud.networking.limited.allowed_hosts
}
```

She then looks for the partner's domain in the output.